With his proposal polished and two days to spare, the founder of a small cybersecurity training company goes to upload it and learns that his business has no account on the agency's submission site.

The grant-rfp-writer skill in Anthropic's Small Business plugin warns about exactly this. Its go/no-go reference, the set of checks to run before writing any grant or RFP response, lists portal registration among the compliance mechanics that decide whether a deadline can be met. It says SAM.gov and several agency systems take days to weeks to register, and that this item kills more finished proposals than anything else on that list.

Because the go/no-go checks come before drafting, registration gets examined before the writing starts. The reference's sample go decision notes "portal registration active" and still flags getting the portal password confirmed that week.